Azure admin consent for Entra SSO (single sign-on) in the Claude Office add-in is a one-time action per tenant, needed when the manifest sets `entra_sso=1`. A Global Admin opens the consent URL and clicks Accept, which completes it. The claude-for-msft-365-install plugin's consent command warns of what happens before that point: NAA sign-in inside the add-in fails, and it fails for every user in the tenant.